Many people who start a free trial of Marcus's language-learning product never come back, and as its growth lead he suspects the app stays silent at moments when a well-timed message would help. He has access to the code but no list of those moments.

The Knock plugin in the Claude plugin marketplace includes a skill for this search, called `knock-lifecycle-opportunities`. It scans a product codebase for activation, engagement and retention moments and recommends lifecycle messaging opportunities, meaning messages tied to the stages a user passes through with a product. The skill is meant for finding onboarding, churn, trial or habit-forming notification candidates. Marcus's trial drop-off falls under trial and churn, so the skill suits his question. Its job is to scan and recommend. Building notification workflows is described under a different skill in the same plugin, `knock-setup`.